**Worked example: preparing a Python project for Claude Managed Agents**

A developer wants a small Python script that lists every agent session in a Claude Managed Agents project. A session is a stateful agent run in a managed cloud sandbox.

*Finding the right reference.* Her first stop, the Messages API reference, turns out to be the specification for direct model interactions. Sessions belong to the Claude Managed Agents reference at `https://platform.claude.com/docs/en/managed-agents/sessions`, which documents the Agents, Sessions and Environments endpoints. All three APIs are in beta.

*Choosing the SDK.* Python has a client SDK, as do TypeScript, Go, Java, C#, Ruby and PHP. A Rust SDK is offered too, in beta. With a Python SDK client named `client`, the auto-paginating iterator follows the `next_page` cursor and walks forward through all sessions:

```python
for session in client.beta.sessions.list():
    print(session)
```

*Checking limits.* Before expanding the project, she reviews what her organization is allowed. The Claude API enforces rate limits and spend limits as a way to curb misuse and manage capacity. She reads the rate limits in the Claude Console at `https://platform.claude.com/spending/rate-limits`. The spend limit is the cap on API usage cost for a month, determined by the usage tier her organization is on, and she notes that figure for the project's cost estimate.